**For the long-horizon coding agent demo from re:Invent 2025, I assume I can give the CDK stack any IAM role name and leave the VPC blank. Correct?**

No on both counts. In the archived anthropics/riv2025-long-horizon-coding-agent-demo repository, the `agentCoreRoleName` context variable is required, and its value must be `claude-code-agentcore-role`, the IAM role for the agent's container. The `vpcId` context variable tells the stack to use an existing VPC. If you leave it unset, the stack creates a new VPC, and the onboarding guide marks that default with "don't do this". Running `make deploy-infra` supplies the correct values for both variables automatically.